Claude Code is partway through a long test-fixing turn when Yuki, a QA engineer, loses patience and runs `/fast`. The work continues at the same pace, and she assumes the command failed.

It behaved as designed. When fast mode is turned on while Claude is working, that turn finishes at standard speed. Fast mode has its own prompt cache (saved processing of the conversation), and the first activation bills the conversation so far as a cache write at fast mode pricing. That charge applies to the first request of Yuki's next turn.

One case brings a cost sooner. If running `/fast` also switches her model, the model switch starts a fresh cache on its own, beginning with the next request in the turn that is still running, because each model caches separately.